Automatic import of earlier third-party sessions is a tool for computers that already ran Claude Desktop on 3P, the desktop app on a third-party inference provider, under an earlier configuration. A typical case is a pilot on MDM that moves to the Enterprise Admin Console. It runs once per computer, in the background, and brings over local data such as sessions, projects, and memory. It doesn't bring over claude.ai history, which still needs the import wizard.